**My chat bridge gets an error listing four event types once the session is out of budget**

*I forward whatever users type into a Claude Managed Agents session. After the budget ran out, every forward fails with a 400 that names some events. What is it telling me?*

The error lists the only events a session accepts while paused at its budget cap, called settle events:

- `user.tool_confirmation`
- `user.tool_result`
- `user.custom_tool_result`
- `user.interrupt`

Any event that starts new work, `user.message` included, gets that 400. Normally you can queue messages without waiting for a particular status, but a `budget_reached` pause is an exception. Hold the users' messages in your bridge, then raise the budget above the consumed list cost or remove it with `"budget": null`. None of the four settle events resumes the session.